# File types that Claude refuses in MCP App downloads

An MCP App is an interactive UI, supplied by an MCP server, that renders in Claude. A view is one rendered instance of that UI. To save a file to the user's device, the view's script calls `app.downloadFile`, which requires `@modelcontextprotocol/ext-apps` 1.1.2 or later. Normally Claude then shows the **Download file** dialog and waits for the user to click **Download**.

Some files never reach that dialog. Claude keeps a blocked list of file extensions, and it refuses any file whose name ends in one of them. The saved name is the last path segment of the item's `uri`, so `file:///setup.exe` ends in `.exe`. The list covers four kinds of file: programs, installers, shortcuts, and some script types. Among the blocked extensions are `.exe`, `.bat`, `.js`, `.jar`, `.dmg`, and `.lnk`. These six are examples from the list, so an extension's absence from them doesn't show that it's allowed.

Scripts fall on both sides of the line. A `.js` or `.bat` file is refused. Other script types, such as `.py` and `.sh`, are saved after the user confirms the download.

Refusal applies to the request as a unit. A request can carry several files, and if Claude refuses one of them, it refuses all of them. The user sees no dialog, and the result of `app.downloadFile` has `isError: true`. That same value also appears when the user cancels, so the result alone doesn't identify a refusal. When no dialog appeared, check the extensions of the files in the request.